Questions about state and the flow of requests in the Model Context Protocol (MCP) lead to five Specification Enhancement Proposals (SEPs), all Standards Track and all Final. Making MCP stateless is SEP-2575 (created 2025-06-18). Working without sessions through explicit state handles is SEP-2567 (2026-03-11). Requests with multiple round trips are SEP-2322 (2026-02-03). The requirement that a server request be associated with a client request is SEP-2260 (2026-02-16), and a TTL for list results is SEP-2549 (2026-04-09).